**My PHP log lines print the agent name for each worker in a workflow run, and I can't tell who did what because the same name keeps repeating. Aren't names supposed to be unique?**

They aren't. In a Claude Managed Agents (beta) workflow run, where an agent-written program runs many agents in separate session threads, several threads can carry the same `agent_name` (`agentName` in PHP and Java, `AgentName` in C# and Go). Keep the name as a label if it helps, but identify each thread by `session_thread_id`. The PHP SDK spells that field `sessionThreadID`; Java uses `sessionThreadId`, and C# and Go use `SessionThreadID`. Adding it to every log line separates the workers.